Suppose a maintenance planner suspects that a spindle repair caused a run of bad parts, but he cannot tell whether the sensor export and the repair log keep the same clock.

In Anthropic's Claude for Manufacturing plugin, the root-cause-capa skill tells Claude not to assume anything about those clocks. Claude reads the clock for each source, and the measured skew (the offset between clocks), from the `## Plant context` block of the plant's configuration. It then confirms the alignment against an event that is visible in two sources.

If alignment cannot be verified, the skill has Claude refuse to correlate across those sources, so the planner gets no claimed link between the repair and the defects. Claude still says which conclusions survive. Clustering of defects by material lot is one such conclusion, because it does not depend on the clocks.